**When I re-enable a key through the Claude API, do I just get an empty 200, or is there something to parse?**

There is a body to parse. A successful call to the Enable API Key endpoint, `POST /v1/organizations/api_keys/{api_key_id}/enable`, answers with HTTP 200 and an `APIKey` object describing the key that was turned back on.

In Anthropic's example response, the object carries `"type": "api_key"` and `"status": "active"`. Alongside those two it shows `id`, `created_at`, `created_by`, `expires_at`, `key_type`, `name`, `partial_key_hint`, `principal` and `scope`. The example's `name` is `"Developer Key"`, and its timestamps look like `2024-10-30T23:58:27.427722Z`. Since enabling a key sets its `status` to `active`, that field is the natural one to read when your code confirms the result.